`max_concurrent_calls` is a setting of the SDK session tool runner in Claude Managed Agents, the helper in Python, TypeScript and Go that executes an application's custom tool calls. Left alone, the runner handles calls one at a time. Raising `max_concurrent_calls` lets more than one run together. The setting is worth increasing when a session uses async tools or subagents, on the condition that your tools are able to overlap.